**Q: A teammate stores reusable prompts on our MCP server. I figured adding the server under `mcp_servers` would be how I use them with Claude. Right approach?**

The `mcp_servers` parameter suits remote servers when you only need tool support. For prompts from a Model Context Protocol (MCP) server, run your own MCP client and use the Anthropic Python SDK's client-side helpers. Fetch the prompt with `get_prompt`, then run each of its messages through `mcp_message`, which produces Claude API message format:

```python
from anthropic.lib.tools.mcp import mcp_message

prompt = await mcp_client.get_prompt(name="my-prompt")
response = await client.beta.messages.create(
    model="claude-opus-5-6",
    max_tokens=1024,
    messages=[mcp_message(message) for message in prompt.messages],
)
```

In this snippet `client` is an `AsyncAnthropic` instance and `mcp_client` is an initialized MCP `ClientSession`. The Python helper converts a single message per call, hence the list comprehension over `prompt.messages`.